**Clay: An AI Platform for Sales Outreach**

Clay is an AI-powered platform built for RevOps (revenue operations) and growth teams. Its purpose is to let those teams run highly personalized sales outreach at scale. Clay uses Claude through the Claude Platform because its users wanted AI-powered outreach that was both high in quality and cost-effective, and Anthropic's case study of the company names Claude 3 Haiku as a model that became a top choice among Clay customers.

The reasoning behind the product comes from Matthew Quan, Clay's enterprise growth lead: "We're automating the mundane. 80% of Sales work today is manual, laborious, data work." Quan's position is that AI can take over this data work, which leaves people free to concentrate on human, creative work.

Three features of the platform carry out that idea. Claygent, Clay's AI research agent, helps teams build lists of leads and enrich them, which means adding information to each lead's record. A data organization feature takes broad segments from a CRM (customer relationship management system) and turns them into specific, targeted lists. The third feature generates personalized messaging, producing tailored content for cold calls and email campaigns.

Anthropic's case study reported three results from Clay's use of Claude. Automated data collection saved hundreds of hours. Performance in generating copy and creative messaging improved. User satisfaction and engagement increased.